**Fork**, the claude.ai/code action that branches a Claude Code Remote Control session into a new session while the original keeps running, fails in some sessions. Examples:

- A `claude remote-control` server launched with `--spawn session` has capacity for its single session only, leaving no room for a fork.
- Claude Code declines when the session is hosted by the VS Code extension or by another app built on the Agent SDK.
- Claude Code can decline when the session is busy. In that case, wait until it goes idle and fork again.

Forking also requires Claude Code v2.1.277 or later on your machine.